**Replay Theater lists MultiEdit among the tools it records, so I assume that was tested alongside Edit and Write?**

It wasn't. The Replay Theater mod was built and tested on Claude Code 2.1.280, and that version has no MultiEdit tool. The mod's authors included handling for it anyway, for Claude Code builds that do have the tool: each edit inside a MultiEdit call becomes its own step in the replay. They state that this path is untested.

What they did test in Claude Code was a rename across three files, which made 5 edits that the pane stepped through with Prev, Next and Close, and a Write of a new file, which showed as one step.